An engineer at a property agency is building video tours. The message panel should show earlier messages when it opens, stay current during the tour, and stop listening when it goes away.

One `useEffect` in the React `Chat` example of the partner-built Zoom plugin (anthropics/knowledge-work-plugins repository) does all three for the Zoom Video SDK for Web. It loads the history, receivers and privilege from the chat client, subscribes to four events with `client.on`, and removes the same four handlers with `client.off` in its cleanup function. Its dependencies are `[client, chatClient]`.

```typescript
useEffect(() => {
  setMessages(chatClient.getHistory());
  setReceivers(chatClient.getReceivers());
  setPrivilege(chatClient.getPrivilege());

  const handleMessage = (payload: ChatMessage) => {
    setMessages(prev => [...prev, payload]);
  };
  const handlePrivilege = (payload: { chatPrivilege: ChatPrivilege }) => {
    setPrivilege(payload.chatPrivilege);
  };
  const handleUserChange = () => {
    setReceivers(chatClient.getReceivers());
  };

  client.on('chat-on-message', handleMessage);
  client.on('chat-privilege-change', handlePrivilege);
  client.on('user-added', handleUserChange);
  client.on('user-removed', handleUserChange);

  return () => {
    client.off('chat-on-message', handleMessage);
    client.off('chat-privilege-change', handlePrivilege);
    client.off('user-added', handleUserChange);
    client.off('user-removed', handleUserChange);
  };
}, [client, chatClient]);
```